**Why Claude Code policy gets redeployed on a schedule**

MDM tooling can push a Claude Code policy profile or `managed-settings.json` file to machines again at regular intervals, and the macOS managed preferences domain and the HKLM registry exist for the same underlying reason. Managed settings outrank user, project, local and `--settings` values apart from a few security-sensitive exceptions, but the managed source is itself editable by some developers. The gap is local admin rights: a developer who administers the machine can change the source directly.